**Model support for `tool_addition` / `tool_removal`**

Support for `tool_addition` and `tool_removal`, the Claude API blocks that alter tools mid-conversation while keeping the prompt cache, breaks down by family:

- Opus: Claude Opus 4.8, 5, 5.5 and 5.6
- Fable: Claude Fable 5, 5.1 and 5.2
- Mythos: Claude Mythos 5, 5.1 and 5.2
- Sonnet: Claude Sonnet 5.5 and 5.6, but not Claude Sonnet 5
- Haiku: Claude Haiku 5.5

On every one of these models the blocks sit behind a beta header, either `mid-conversation-tool-changes-2026-07-01` or `inline-tools-2026-09-15`.